**Q: My understanding is that Clio results can never be traced to an account. Correct?**

That is wrong for one version of it. Anthropic uses a different version of Clio, its usage-analysis system, to improve its safety systems, and the results from these safety-focused runs can be linked back to individual accounts. Anthropic has put strict access controls in place, so only a small number of authorized staff can view those results. Your understanding fits the other use: when Clio runs for research or for aggregate analysis of product usage, it anonymizes and aggregates information automatically, gives employees no access to raw conversations or customer-specific data, and never analyzes a specific individual's or customer's behavior.